**Design note: how a chat behaves once it uses linked accounts**

Personal Finance in Claude (beta, US only, on Pro, Max, and Ultra plans) makes linked bank data available in chats through Plaid, a network that connects apps to banks. Several rules govern those chats.

*Reading versus changing links.* By default Claude reads linked accounts without asking each time, and the user can change that in the Plaid connector setting. Linking or unlinking a bank from a chat is treated differently: Claude asks first.

*Memory, search, and recap.* After Claude has used the accounts in a chat, it is designed not to save anything from that chat to memory and not to search that chat later. The chat, title included, is also left out of the monthly recap.

*Output formats.* Text, tables, and plain text files such as .csv remain available in that chat. Claude may not be able to run code there or work with Word, Excel, PowerPoint, or PDF files.

*Publishing and sharing.* Claude asks before it publishes an artifact from such a chat. The artifact may include bank account data, and it stays until the user deletes it, even if the chat is deleted. A shared chat link shows the user's messages and Claude's replies, including account figures, and can also show a chart or artifact Claude made.

*Training and retention.* Conversations in the Personal Finance hub aren't used to train Anthropic's models, while the user's privacy settings apply to anything shared outside the hub. The data stays in chat history until the chat is deleted, subject to Anthropic's data retention practices. Anthropic's hosting service providers also handle bank data, and Plaid applies its own terms and privacy policy.